**Q: What's CoCounsel, and where does Claude come in?**

CoCounsel is a Thomson Reuters platform for legal and tax professionals, and Thomson Reuters uses Claude in Amazon Bedrock to power it. Anthropic's guide "Building effective AI agents" says CoCounsel delivers expertise from 3,000+ subject matter experts along with over 150 years of authoritative content. It processes complex contracts and tax documents, and the guide credits expert validation for what it calls the platform's rigorous accuracy. The guide presents it as an example of enterprise legal knowledge at scale.